LatchBio is a listing in the plugins section of the Claude marketplace, found at claude.com/marketplace/plugins/latchbio. Its one-line description reads "Analyze data and launch bioinformatics workflows." What the listing provides is the Latch MCP, which connects Latch to Claude. The LatchBio page also carries an "Add to Claude" link that opens in a new tab.